"No customer was named, so the default margin applies" discloses pricing policy, while a note about the delivery location a price assumes is something the recipient needs. The first belongs on the internal cost sheet, where the estimator loses none of its value and the customer learns nothing from it. The second remains in the document that is sent. This split governs assumptions in customer quotes and supplier RFQ packages produced by the Claude for Manufacturing plugin.